**Claude sent my memory handler a `view_range` of `[40, -1]`. What does the negative number mean?**

It means "to the end of the file", so return line 40 and everything after it. In Claude's memory tool, the `view` command shows either a directory's contents or a file's contents, and `view_range` is an optional field for text-file views. It comes in two forms:

- `[start_line, end_line]` selects those lines.
- `[start_line, -1]` selects from `start_line` through the last line.

This input asks for lines 1 to 10 of a notes file:

```json
{
  "command": "view",
  "path": "/memories/notes.txt",
  "view_range": [1, 10]
}
```

Since the field is optional, your handler also has to accept `view` calls that omit it.